Among the Claude API calls that fail with 403 from a `limited` cloud sandbox, vault, vault credential, memory store, memory and memory version requests have their own messages. The other restricted 403 calls share one catch-all text. It originates at the Claude API, so a developer who adds hostnames to `allowed_hosts` in the Claude Managed Agents (beta) environment will keep getting it until the call is made from outside the sandbox. The full text of that catch-all is `Access restricted by network policy. Contact IT Administrator.`